**The Neon connector for Claude: an overview**

Neon has a connector in the Claude marketplace on claude.com, where its tagline reads "Postgres, Object Storage, Managed Better Auth, and more". The connector lets a user manage Neon projects directly through Claude, and every capability described below is reached through natural language commands.

*Data and schemas.* Through the connector, Claude can run SQL and transactions on Lakebase Postgres. It can also inspect table schemas, meaning the definitions of how tables are structured, and diff them, meaning compare them to show what differs.

*Isolation and provisioning.* The connector creates copy-on-write branches, whose stated purpose in the listing is isolated work. Provisioning is covered as well, for two services: Auth and the Data API.

*Debugging, performance and reference.* When something needs debugging, the connector can query logs from two places, Serverless Functions and Object Storage. Slow queries can be tuned through it, and the Neon docs can be searched from the same conversation.

A single working session might touch several of these areas. A developer could ask Claude to create a branch, inspect the schema of a table, run a transaction, and look up a topic in the Neon docs, each time by describing the request in ordinary words. The listing attaches one standing piece of advice to all of this: "Always review and authorize actions before execution."